`updated_at` is a date-time field on `BetaTelemetryDestination`, the object that represents an OpenTelemetry destination in the beta Claude API. It records when the destination's configuration or its state last changed, where state means whether the destination is enabled or disabled. New delivery results recorded in `delivery_health` leave `updated_at` alone, so a successful or failed delivery showing up there does not move the timestamp.